**Several tool outputs, one user message**

However many tools a response calls, Anthropic's orchestration mode example for Claude Platform (Python SDK, `claude-opus-5-6`) replies with a single user message. Fan-out requests have been handled by `run_workflow` using the call's `subtasks` (an empty list if absent), shell requests by `handle_bash_block`, and unrecognized names by an "unknown tool" error. Shell commands run unsandboxed on the local machine, so add sandboxing before going beyond local experimentation. Each outcome is tied to its call by ID in a `tool_result` block.

```python
tool_results.append(
    {
        "type": "tool_result",
        "tool_use_id": block.id,
        "content": output,
        "is_error": is_error,
    }
)
# after all blocks are handled:
self.messages.append({"role": "user", "content": tool_results})
```